**Q: We run Claude Code sessions in a self-hosted environment and want saved credentials attached to their outgoing requests. What component does that, and how do I operate it?**

That's the self-hosted Agent Proxy, which adds saved credentials to requests coming from sessions in your self-hosted environment. You manage it with `claude self-hosted-agent-proxy` and four subcommands: `download` fetches the pinned proxy version, `run` starts the proxy, `status` reports whether it's ready, and `doctor` checks its health.

```bash
claude self-hosted-agent-proxy status
```

The feature is in public beta and runs on Linux only. Use Claude Code v2.1.352 or later with it.